`auto_raise.expires_at` is the RFC 3339 datetime at which an automatic raise of a member's per-user spend limit expires, and that moment is the start of the limit's next period. Expiry and reversion are separate events: the limit keeps the raised amount until Anthropic reverts it some time later, so `expires_at` can be in the past. The field appears in rows from the Claude API's beta List Effective Spend Limits endpoint, for Claude Enterprise organizations only.